The retention refusal for customer-managed encryption keys (CMEK) comes back when someone attaches a key to a Claude workspace that doesn't retain data. Its full text is:

```text
CMEK keys can only be attached to workspaces in this organization that have inference data retention enabled.
```

Seeing it means the organization uses legacy zero data retention (Legacy ZDR). The remedy is to switch the workspace to **Standard data retention** and then attach the key.